Zero attachments in a month seemed implausible to a semiconductor firm's tools engineer, whose colleagues paste long test logs and upload datasheets into Claude constantly. His counter scans only the cloud-side transcripts of their chats.

Those transcripts come from the Compliance API's `GET /v1/compliance/apps/sessions/remote/{session_id}/messages`. When a chat in the unified Claude experience continues in a remote session (`product_surface` is `cowork_remote`), the session's user messages do not include attached files or long pasted text. They usually give no sign that such content exists, so the gap is invisible from the transcript alone.

The chat record lists that content under `files`. He retrieves it with the chat endpoints (Get chat messages), using the same Compliance Access Key and `read:compliance_user_data` scope. He keeps the session transcript as well, because it can hold content that the chat lacks. The session endpoints are available only to Claude Enterprise organizations.